Status bar and transcript are two parts of the terminal view that `ant beta:sessions connect` (`ant` CLI 1.32.0 or later) opens for a Claude Managed Agents session. The bar indicates one of three states: running, idle, or waiting for your approval. The transcript presents the conversation live, made up of messages and tool calls, and each tool call is shown with its duration and its outcome.